`client.beta.organization.workspaces` is the Python SDK entry point for managing an Anthropic organization's workspaces through the Claude Admin API. It corresponds to `/v1/organizations/workspaces` and has five methods: `create`, `retrieve`, `list`, `update` and `archive`.

```python
workspaces = client.beta.organization.workspaces.list()
```

With the `ant` CLI, the command group is `ant beta:organization:workspaces`, used with `create`, `list`, `update` or `archive`.